Plugins API use cases for Claude Enterprise organizations fell into three groups as of December 14, 2026, the date the API left beta. The first was inventory: finding out which plugins the organization has. The second was publishing, meaning that new versions of a plugin could be released from the organization's own pipelines. The third was access control, deciding who can use each plugin.